**How do I stop prompt caching from skewing a cost comparison between Claude effort levels?**

Take two precautions. First, give every level its own session. On the Claude API, changing top-level effort (`output_config.effort`) in the middle of a session invalidates the prompt cache, which distorts the cost you record for the level you switched to. Second, batch the work by setting: finish every sample request at one level before starting the next level, and keep the requests in a stable order each time. With requests A, B and C, that means A, B, C at `low`, then A, B, C at `medium`. This keeps cache reads comparable across the settings.